`skills.max_description_chars` (`CMA_SKILLS__MAX_DESCRIPTION_CHARS`) sets the longest `description` that a skill's `SKILL.md` file can have on a self-hosted Claude Managed Agents server, and its default is `1024` characters. Its companion, `skills.max_name_chars` (`CMA_SKILLS__MAX_NAME_CHARS`), does the same for the file's `name`. That one defaults to `64` characters and can be raised no higher than `255`.